**Bytes decide, not the link text**

Applications that hand out expiring signed links end up sending the Claude API a fresh URL for the same file. Preserved thinking tolerates this as long as the new address serves the same bytes, because content is what gets compared. Trouble starts when the fetched image or document no longer matches the first fetch, as can happen after a re-upload, or when the block itself changed. The diagnosis then shows kind `media_content_changed` with pattern `image_url_resigned`.